"We have an HTML report now, so stop posting the table," suggests a teammate on a Claude-based snow-conditions writer for ski resorts. The team is running an eval hill-climb, the loop of changing a Claude app and rerunning a fixed eval, and the suggestion works for only one of the two report types.

The lite report shows only the primary metric. The markdown status table, one row per round, is what carries the guardrail, perf, `$/run` and `spend` columns, so with the lite report that table gets pasted into chat under the round's one-line headline.

The full viewer is different. Its Summary tab is exactly the status table, sortable and with the diff drawer one click away. With the full viewer, the headline is followed by a pointer to `report.html#tab=summary` instead of the table.